Identifying bottlenecks, building the business case and catching technical issues quickly all get easier, Anthropic's authors say, when an organization can see per-team usage, cost and tool failures for Claude Code. That visibility comes from exporting session telemetry to a system that is already being monitored. Having this export working for at least one team is one of the six prerequisites in "The path to an AI-native SDLC", dated December 17, 2026.